Claude is excellent at tracking evidence in a literature review, and it can find relevant passages in papers quickly. Even so, critical citations should always be verified by the researcher. Any quote that is central to the argument needs to be double-checked against the original paper before the work is submitted. The recommended division of labor has Claude locating the passage and the user confirming the exact wording personally.